**Following the Study Product from Supply to Return**

A trial product passes through several stages, and the FDA Clinical Protocol Template assigns them to different subsections. The template is an asset of the clinical-trial-protocol skill in Anthropic's anthropics/healthcare repository. This sequence draws on Section 6.1.2 (Dosing and Administration) and Section 6.2.1 (Acquisition and accountability).

**Stage 1: Supply.** Section 6.2.1 asks how the study intervention and the control product will be provided to the investigator.

**Stage 2: Distribution.** The same subsection asks how and by whom the intervention will be distributed, including the participation of a drug repository or pharmacy.

**Stage 3: The wait before administration.** Section 6.1.2 asks, if appropriate, for the maximum hold time once the product is thawed or mixed.

**Stage 4: Taking the dose.** Any specific instructions to participants about when or how to prepare and take doses are described in Section 6.1.2, together with safety precautions for administration and the handling of delayed or missed doses.

**Stage 5: Adjustment.** Section 6.1.2 also addresses dose modifications for specific abnormal laboratory values of concern, or for other adverse events known to be associated with the intervention. A dose de-escalation schema with intervention modifications is provided if appropriate. Reasons for withdrawing participants are cross-referenced to the relevant sections and are not restated in 6.1.2.

**Stage 6: Leftover product.** Section 6.2.1 covers plans for disposal of expired product or return of unused product.

For stages 1, 2 and 6, detailed information may be placed in a manual of procedures (MOP) or a separate standard operating procedure (SOP).